**Q: Our QuickBooks has dummy customers left over from setup. Will invoice-chase draft reminders to them?**

A: The invoice-chase skill in Anthropic's small-business plugin anticipates this, noting that some QuickBooks accounts receivable setups include internal billing accounts or test records. It gives Claude two checks to run before drafting anything. First, customers whose email domain matches the owner's own domain are to be filtered out. Second, any customer name containing "Test," "Internal," or "Demo" is to be flagged. The two checks have different outcomes: a match on the email domain removes the customer from the list, while a match on one of those three words in the name raises a flag.